**Since Claude Sonnet 5.5 is legacy now, I figured it must be the bargain option. Where does it land on price?**

Legacy status brings no discount: Claude Sonnet 5.5 has the same base price as the current Claude Sonnet 5.6. Here are the base prices per million tokens, input / output:

- Claude Fable 5.2: $8 / $40
- Claude Opus 5.6: $4 / $20
- Claude Sonnet 5.6: $2 / $10
- Claude Sonnet 5.5: $2 / $10
- Claude Haiku 5.5: from $0.10 / $0.50

That puts Claude Sonnet 5.5 at half the rate of Claude Opus 5.6 and a quarter of the rate of Claude Fable 5.2. It sits above Claude Haiku 5.5, whose figures are starting prices.